Page 2 of the Parameter Strategy Document, the template produced by the Parameter Fixation Strategy skill in Anthropic's bio-research plugin, sets out a recommended strategy. It names one core fixed parameter along with its rationale, the scientist's advantage in it and what it enables. It lists the parameters that should float, that is, stay open to change. Under "If Core Assumptions Fail," each failure scenario states which parameter to unfix and gives two alternative configurations.